**Decision guide: which Anthropic traffic does your rule govern?**

A website can receive two kinds of automated traffic from Anthropic, and each needs its own decision.

**Robots.** These are Anthropic's crawlers and fetchers, including ClaudeBot, Claude-User and Claude-SearchBot.

**Agentic browser use.** Certain Claude products, Claude Duet among them, complete tasks for a user through a browser hosted by Anthropic, acting at that user's direction. These requests carry the `Claude-Agent` token in their User-Agent header. They do not belong to the robot group.

Use these questions to decide.

*Do you want your users to be able to hand tasks on your site to Claude?* Allow Claude-Agent traffic. Your users can then ask their Claude services that use Anthropic-hosted browsers to complete tasks on your website.

*Do you want to prevent that?* Disallow Claude-Agent traffic. Your users will be unable to have those services complete tasks on your site.

*Have you already set preferences for ClaudeBot, Claude-User or Claude-SearchBot?* Those preferences are independent of your choice about agentic browsers. They do not settle the Claude-Agent question, and you still need to decide it.

*Does a decision about Claude-Agent commit you to the same one for the robots?* It does not. You can manage the two separately. A booking site, for example, might block ClaudeBot and still allow Claude-Agent traffic so that customers can have Claude complete tasks there. Another site might permit the crawlers and fetchers and disallow agentic browsers.

Whichever way you decide, treat a request as genuine Claude-Agent traffic only after checking that its IP address is listed under Claude-Agent at https://claude.com/.well-known/sail, because anyone can send the same header.